An organization that has not been verified through any of Anthropic's verification programs (the Cyber Verification Program is an example) cannot use Claude Mythos 5.2 (`claude-mythos-5-2`). It does not lose capability by that restriction, because a model with the same capabilities is open to all customers. That model is Claude Fable 5.2 (`claude-fable-5-2`), the most capable Anthropic model that every customer can use.